**Command-sourced plugins blocked though `disableCommandPluginSources` is unset**

Claude Code can refuse to install or update a plugin with a `command` source even when the administrator never set `disableCommandPluginSources`. The marketplace-declared command that would produce the plugin isn't run, and the refusal says command-sourced plugins are disabled by your organization's managed settings. A second managed setting explains it: as long as `disableCommandPluginSources` has not been set, the block follows from `allowManagedHooksOnly` on its own.